**Q: Yesterday I worked out a tagline with Claude in one chat of my project. Since all my chats are in the same project, a new one will already have that conversation as context, right?**

Don't count on that. Context is not shared across separate chats within a Claude project unless the information is added to the project knowledge base. The knowledge base is the set of files attached to the project, and it is used across all chats in that project. To make the tagline available everywhere, put it in a document or text file and add that file to the project knowledge. Claude will then consider it automatically in each chat you have inside the project.